Status 400 is what the Claude API sends back when a request tries to remove a workspace from a telemetry destination that keeps no workspace list. The destinations in that state are those with `workspaces.type` set to `all`. So if `DELETE /v1/organizations/telemetry_destinations/{destination_id}/workspaces/{workspace_id}`, the Remove a Telemetry Destination Workspace call, fails with 400, check whether the destination's `workspaces.type` is `all`. A destination that has a list but lacks the named workspace gives 404 instead.